**Getting past a `disableSideloadFlags` refusal**

The managed setting `disableSideloadFlags` makes Claude Code reject `--plugin-dir`, `--plugin-url`, `--agents` and `--mcp-config`. To proceed, load the plugin from an approved marketplace (a catalog that Claude Code installs plugins from), or ask your administrator to remove the setting. Xcode is a special case. If the message appears there, for either `--mcp-config` or `--plugin-dir`, ask the administrator to allow Xcode's MCP server.